**What stays the same when a session stream request moves between platforms**

Moving a Managed Agents event stream request from the Claude API to Claude Platform on AWS or to Google Cloud (Anthropic managed) changes the host and the authentication, but two headers carry over unchanged. In all three example calls to the beta Stream Events endpoint (`GET /v1/sessions/{session_id}/events/stream`), the version is `2026-10-21`, sent in `anthropic-version`, and the beta flag is `managed-agents-2026-04-01`, sent in `anthropic-beta`.